# Self-test: request limits and row anatomy for Claude usage analytics

Check your understanding of the Usage and Cost Analytics API, a Claude Platform beta whose requests carry `anthropic-beta: analytics-usage-cost-2026-08-24` and `anthropic-version`.

**1. A parser reads `row["usage"]` on output from `GET /v1/organizations/analytics/cost`. What is wrong?**
Cost rows keep their metrics under `cost`; `usage` belongs to the usage endpoint. The other two parts are common to both: the period (`starting_at`, `ending_at`) and `group`, which carries every dimension.

**2. Can one request group by `model`, `workspace_id`, `service_tier`, `actor`, `api_key_id` and `speed`?**
No. That is six dimensions, and `group_by[]` allows five.

**3. After grouping by `model` alone, why is `workspace_id` empty, and why does one row lack a model?**
A dimension left out of `group_by[]` is always `null`. A grouped one is `null` when the row has nothing to put there, as happens with `model` on code execution usage.

**4. Do 140 workspace IDs fit in one filter?**
They do not, because a filter accepts at most 100 values. In a query string each value is its own bracketed entry, for example `models[]=claude-opus-5-6`.

**5. A request filters on two workspaces and one model. Is usage of that model in a third workspace included?**
No. The workspace values are alternatives (OR), but the workspace filter and the model filter must both hold (AND).

**6. With `order_by=requests` on the usage endpoint, which row comes first?**
The one with the most requests in the whole range. Ranking runs from largest to smallest unless `order=asc` flips it.